Lucía maintains a documentation site and has a Claude Code hook that appends notes to a log at the top of the working copy. Whenever a shell command changes into a subfolder, her script's guess about the top folder goes wrong and stray logs appear in odd places. Sessions that run in a git worktree confuse it further.

Claude Code 2.1.359 (January 5, 2027) added a field to hook input that gives her a steady reference: `session_root_dir`. It holds the folder that the session works from, such as its worktree, and a shell `cd` does not move it. Lucía changes her script to read `session_root_dir` from the input that the hook receives and to build the log's path from that value. The log then lands in the session's folder no matter where `cd` has gone.